Whenever a translation agency onboards a new client website, its one engineer pastes the same six prompts into Claude Code in order: extract strings, build locale files, wire up the switcher, test, and so on. He would like to define that plan once and run it.

Workflows matched that need. They arrived in Claude Code as a research preview on May 28, 2026, and let users define and run multistep agentic plans.

Two other Claude Code changes came the same day and touched his setup. Auto mode was expanded to more users for long-running tasks, such as a large site's string extraction. Users on the Max plan also began defaulting to fast mode on Claude Opus 4.8, which applied to him only if he subscribed to Max.